Replacement parts for a laundromat's machines come from several suppliers, and the ordering agent keeps one page open for each. After a click changes one page's address, the developer wants to send details for that page only.

The browser use tool (`browser_toolset_20260801`) wants the whole list. Your application reports tabs in a `browser_state` block, and whenever that block is sent, `tabs` is the full inventory of open tabs, not only the ones that changed.

Whether to send the block depends on the member. Successful `new_tab`, `switch_tab`, `close_tab` and `list_tabs` results always consist of one. On any other member, such as `left_click` or `navigate`, it is optional. Attach it when a tab opened or closed, the active tab changed, a tab's title or URL changed, or there are `state_changes` to report. The changed address qualifies, so this click's result lists every supplier's tab. Error results never carry the block.